**Q: I assume the ICD-10-CM Coding Skill just assigns a code to every condition and symptom that appears in the note. Is that how it works?**

It doesn't work that way. The ICD-10-CM Coding Skill, part of the Claude for Healthcare plugin, has a step called claim selection, which decides what belongs on the claim for that encounter.

Two things go on the claim: the reason for visit and the conditions managed during this visit. Three things stay off: history mentions, uncertain diagnoses, and symptoms already explained by a coded diagnosis. A condition that the note mentions only as history therefore isn't placed on the claim, and neither is a diagnosis that the clinician left uncertain.